**Q: Attendee search in the RainFocus connector: which fields?**

Four are named. With the RainFocus connector, Claude can look up event attendees by name, by email, by company, or by custom attribute. That means you are not limited to knowing exactly who you want: a request for the attendees from a particular company is a supported kind of lookup, as is a search on a custom attribute. The connector's Claude marketplace listing says such lookups come live from the event rather than from a CSV export. They require a RainFocus account with Integration Suite access and a configured MCP Profile.